Fields stored, comments usually impossible to save, and any comment that did get saved still stored: this combination applies to Security posture attestations in claude.ai under one particular data-handling setting. The fields are details such as the security control and its value of Completed, Accepted risk, or Failed, while a comment is the written answer attached to the attestation. The setting in question is the HIPAA-ready Enterprise plan.